**Q: Which parts of our plugins work in Chat in Claude Desktop on third-party (3P)? Skills, hooks, sub-agents?**

A: Skills and hooks work, but sub-agents don't.

Skills need Claude Desktop 1.44121.4 or later. User-created skills are available in Chat, along with skills from organization plugins, plugin marketplaces, and user-added plugins, and you can call them as slash commands. A skill that runs scripts also needs advanced file analysis, the option that lets Claude run code in a local sandbox.

Hooks from those plugins need Claude Desktop 1.52386.0 or later, and they run in chats as they do in tasks. Plugin sub-agents do not run in Chat at all.